`Anthropic::Models::message_param` is an RBS type alias in the Claude API Ruby SDK. It used to stand for the hash form of a message. In v2 (API version `2026-10-21`) it is the union of the user, assistant and system message classes. Use it in RBS signatures, because a value typed `Anthropic::MessageParam` has neither `role` nor `content` there. The beta alias is `Anthropic::Models::Beta::beta_message_param`.

```text
Anthropic::MessageParam  ->  Anthropic::Models::message_param
```